A data scientist wants her Python notebook to print a line whenever the main agent passes work to a helper. Her current trick is to turn each message into a string and search it for the helper's name, which also matches ordinary text.

The Python Claude Agent SDK offers a typed check. Helpers are subagents, and Claude invokes them through the Agent tool. Import `ToolUseBlock` from `claude_agent_sdk`, loop over `message.content` when the message has content, and test the block's type and name. Matching both `"Task"` and `"Agent"` covers versions before Claude Code v2.1.63, which used `"Task"`. The `subagent_type` input names the subagent.

```python
from claude_agent_sdk import ToolUseBlock

def log_subagent_calls(message):
    if hasattr(message, "content") and message.content:
        for block in message.content:
            if isinstance(block, ToolUseBlock) and block.name in ("Task", "Agent"):
                print(f"Subagent invoked: {block.input.get('subagent_type')}")
```

She calls this function on each message that `query()` streams.